**Troubleshooting: `input_required` retries that go wrong**

These entries apply to the ephemeral tool workflow (tools with no accumulated server-side state) in Model Context Protocol proposal SEP-2322, Multi Round-Trip Requests, created 2026-02-03. The proposal is Final, and the current MCP specification overrides it where the protocol changed afterwards. In this workflow a server answers a tool call with `"resultType": "input_required"`, and the client later retries with answers.

**The retry carries the same `id` as the first call.**
The client is treating the retry as a continuation. It is a separate request, and its JSON-RPC `id` MUST differ from the original's. If the first `tools/call` used `"id": 2`, send the retry with a new value such as `"id": 3`. Independence also means that the server handling the retry needs nothing except the contents of that request.

**The server cannot find an answer it asked for.**
Compare the keys. The retry's parameters follow `InputResponseRequestParams`, an extension of `RequestParams` with optional `inputResponses` and `requestState` fields that any client-initiated request may include. A request issued under the key `github_login` in `inputRequests` needs its response under `github_login` in `inputResponses`, and the same holds for every other key.

**State shows up on unrelated traffic.**
Check whether the client attaches `requestState` to everything it sends. That field and `inputRequests` concern one thing, the next retry of the original request. Parallel requests, whether a tool list or a different tool call, make no use of them.

**Messages follow the incomplete response on an SSE stream.**
The fault is on the server. An incomplete response usually goes out alone, without SSE. Sending it on a stream, for instance after progress notifications, remains legal for now, though a future SEP may change that. Nothing may come after it on that stream.